# How to run the Claude Commerce Agents demos

The `anthropics/commerce-agents` repository ships demos of its two Claude-based agents: a shopping agent for a business's customers, embedded in its app, and a merchant agent that staff use for back-office work. The demos use invented content throughout. Every person, product, brand and company in them is fictional, and the sole company is ACME.

**Before you start,** have Python 3.11+ and Node 22 installed, along with an Anthropic API key.

**Step 1. Clone the repository and create a virtual environment.**

```bash
git clone https://github.com/anthropics/commerce-agents.git && cd commerce-agents
python3 -m venv .venv && source .venv/bin/activate
```

**Step 2. Install the Python side.** This installs the seven packages and their pinned dependencies.

```bash
pip install -r requirements.txt
```

**Step 3. Add your key.** Copy the example file, then set `ANTHROPIC_API_KEY` in `.env`.

```bash
cp .env.example .env
```

**Step 4. Install the web apps.** The eight web apps share one workspace, so a single install covers them.

```bash
(cd examples && npm ci)
```

**Step 5. Start a vertical.** This brings up the API on port 8000 and the retail storefront on port 3000.

```bash
python scripts/run_demo.py retail
```

By default the script opens the storefront. Adding `--merchant` starts the portal instead, and `--all` starts both surfaces. Each vertical has its own pair of ports:

| Vertical | Storefront | Portal |
|---|---|---|
| `retail` | :3000 | :3100 |
| `travel` | :3001 | :3101 |
| `telecom` | :3002 | :3102 |
| `entertainment` | :3003 | :3103 |

The README of each vertical lists prompts to try on both surfaces.